Separate workspaces for each environment, each with its own set of people, can be set up by hand in a Claude Console organization, where teams build with the Claude API. A workspace is where a request to Claude runs and where the files and batches it creates stay. To manage those workspaces and the organization's members from a program, call the Admin API, after obtaining an Admin API key or token as the credential.